**Q: I tried base64-decoding `X-Zoom-App-Context` for my Zoom App and parsing it as JSON. That should be enough, shouldn't it?**

No, the header is encrypted. In the Node.js sample from the partner-built Zoom plugin's Zoom Apps architecture reference (Anthropic's knowledge-work-plugins repository), base64 decoding is only the first step. The first 12 bytes are the IV, the last 16 are the auth tag, and the middle is ciphertext. The key is the SHA-256 hash of the app's client secret, and the cipher is `aes-256-gcm`:

```javascript
const crypto = require('crypto');

function decryptContext(header, clientSecret) {
  const buf = Buffer.from(header, 'base64');
  const iv = buf.slice(0, 12);
  const encryptedData = buf.slice(12, buf.length - 16);
  const tag = buf.slice(buf.length - 16);

  const key = crypto.createHash('sha256')
    .update(clientSecret)
    .digest();

  const decipher = crypto.createDecipheriv('aes-256-gcm', key, iv);
  decipher.setAuthTag(tag);

  const decrypted = Buffer.concat([
    decipher.update(encryptedData),
    decipher.final()
  ]);

  return JSON.parse(decrypted.toString());
}
```

JSON parsing happens last, on the decrypted bytes.